At a municipal transit agency, the rider-alerts team and the maintenance-log team share one pile of Claude API credentials, told apart only by name prefixes in a wiki. Each team wants its own people and its own limits, while the finance office insists on a single bill.

Workspaces on Claude Platform fit this arrangement. A workspace organizes API usage inside one organization, so projects, environments, or teams stay separate while billing and administration remain centralized. The agency creates one workspace for rider alerts and another for maintenance logs, then assigns members, service accounts, Developer API keys, and resource limits to each. A key scoped to one workspace can only access resources within it.

Each workspace has an identifier with the `wrkspc_` prefix, which replaces the wiki's naming scheme:

```
wrkspc_01JwQvzr7rXLA5AGx3HKfFUJ
```